`effort`, nested inside `output_config` in a Claude API request, governs how an agent weighs thorough work against the number of tokens it spends. On models that support the parameter, two values serve as reference points. `medium` is often a favorable balance between the two goals, though not in every case. `max` belongs in work where a correct result matters more than what the run costs.

```
output_config: {effort: "medium"}
output_config: {effort: "max"}
```